**Q: I skipped `bun install` for the doc-extract skill in Claude for Healthcare. I assume that means it can't extract anything from my PDFs or Word files until I run it?**

That is only partly true. Without the `bun install` setup, the doc-extract skill in Anthropic's Claude for Healthcare plugin can still extract PDFs through a fallback to `pdftotext -layout`, provided that poppler is installed on the machine. Your Word files are a different case. The skill states that other binary formats require liteparse, the npm package `@llamaindex/liteparse` that the install step pulls in and that handles PDF, DOCX, XLSX and PPTX. To process DOCX files, run the one-time setup:

```bash
cd <this skill dir> && bun install
```